**Q: I saw something called Rocket Lawyer in the Claude marketplace. What does it actually do?**

Rocket Lawyer is a plugin listed in the Claude marketplace at claude.com/marketplace/plugins/rocketlawyer, where it is described as "Attorney access for contract reviews & legal protection." Its purpose is to connect you, from inside Claude, with Rocket Lawyer's network of attorneys so that you can talk through a legal matter. The listing names three kinds of matter it covers: a quick question, a complex situation, and a document that needs a closer look. According to the listing, you don't have to switch to other software or start over somewhere else to reach an attorney.